Priya leads a four-person team building a billing service, and she is writing the onboarding notes for a new hire's laptop. She wants the newcomer to start on a more settled build of Claude Code and not the very newest one, and she would like future automatic updates to follow that same pace without a second configuration step.

The Claude Code native installer handles this with a single argument. It accepts either a release channel, `latest` or `stable`, or a specific version number such as `2.1.89`. Run with no argument at all, it installs the latest version. The detail that matters for Priya is that the channel picked during installation becomes the default channel for auto-updates. So her notes for macOS, Linux or WSL read:

```bash
curl -fsSL https://claude.ai/install.sh | bash -s stable
```

After that, the new hire's auto-updates default to the `stable` channel.